Yusuf runs a travel agency's assistant connected to an airline server and a hotel server. Both offer `skill://refunds/SKILL.md`, and his loading tool, which takes only an address, cannot tell which one is meant.

SEP-2640, the Model Context Protocol (MCP) Skills Extension (created 2026-04-23, status Final), anticipates that two connected MCP servers may serve the same URI. For that reason both tools in its illustrative host sketch take a `server` parameter, the name of the connected MCP server, beside `uri`. They are `read_skill`, which loads a skill's `SKILL.md` instructions into context, and `read_resource`, which reads any MCP resource. A call's arguments would look like this:

```json
{ "server": "airline", "uri": "skill://refunds/SKILL.md" }
```

The `server` parameter is just one disambiguation strategy. Yusuf may instead rewrite URIs with a per-server prefix, scope by session, or use another approach suited to his architecture.